Mei tracks connector use for a marketing agency by reading only `chat_metrics`, and she wants to include colleagues who turned on Chat and Cowork unified, which brings Cowork's features inside claude.ai chat. List User Activity (`GET /v1/organizations/analytics/users`, Claude Enterprise plan, API key with the `read:analytics` scope) reports their activity under `chat_cowork_unified_metrics.chat`.

There, `connectors_used_count`, `distinct_artifacts_created_count` and `distinct_connectors_used_count` measure the same things as the same-named fields in `chat_metrics`, but for activity recorded while members had the unified experience on. `distinct_connectors_used_count` is approximate, with typical error under 2%, when Mei queries a range with `starting_date` and `ending_date`, and it is null on aggregated rows where it cannot be computed. The whole block is omitted where Chat and Cowork unified is not available.